**The keep decision for `v1` in the support-desk as-tool run**

`v1`, the variant that calls `diagnostics` as a tool in the single-agent-loop-kit's support-desk example, was kept by the person's decision on 2026-10-09. Before deciding, they had tasks t01 and t10 rerun at 4 reps each under the variant names `baseline-t01-t10` and `v1-t01-t10`. At their request the old delegate route to `diagnostics` stayed in the code, so that the branch remained exactly what was scored, commit 52251d4. The branch was not merged to `main`.